A franchisor of home repair businesses has each franchise in a separate Zoom subaccount. Its training manager wants to gather recorded booking calls and their transcripts from across the franchises to build lessons for new staff.

The permission aimed at subaccounts is Zoom's classic OAuth scope `phone_recording:master`. The classic scopes reference in the Zoom plugin's oauth skill, located in `partner-built/zoom-plugin` within `anthropics/knowledge-work-plugins`, describes it as "View and manage subaccounts' call recording information." Five APIs are associated with it: Get user's recordings, Get call recordings, Get recording by call ID, Download a phone recording and Download a phone recording transcript. An app holding `phone_recording:master` would find recordings with the three Get APIs, then fetch the recording or its transcript with the two Download APIs.